The shell startup file of a developer at an e-bike rental network sets `ANTHROPIC_API_KEY` automatically. One morning she exports a fresh `org:admin` access token, runs her Python admin script, and finds it behaving as though the token didn't exist.

Both variables feed the same default client. For Admin API calls, `anthropic.Anthropic()` in Python reads an Admin API key from `ANTHROPIC_API_KEY` or an access token from `ANTHROPIC_AUTH_TOKEN`. The key takes precedence: as long as `ANTHROPIC_API_KEY` is set, the SDK and the `ant` CLI send the key and ignore the token.

Clearing the variable in the administration shell fixes it:

```bash
unset ANTHROPIC_API_KEY
```

The script's code stays the same:

```python
client = anthropic.Anthropic()

organization = client.organization.retrieve()
```

With only `ANTHROPIC_AUTH_TOKEN` left in that shell, the call carries the token.